On a partner cloud, a Claude response can arrive with no explanation of a thinking-block failure even though the conversation did break, since the proxy there may not pass the diagnosis along. A diagnosis can also be thin: when the failed block was created by an organization other than yours, you get only the bare fact, without kind, pattern or changed path. Both limits apply to the unpublished preserved-thinking header `anthropic-thinking-prefix-mismatch`, whose absence means that no diagnosis was delivered and says nothing about whether a break occurred.